**`BOOption` timer and countdown fields**

`BOOption`, the settings struct for breakout rooms in the Zoom Windows Meeting SDK, has three timer fields and a countdown field. `IsBOTimerEnabled` turns the timer on. `timerDuration` holds its length in minutes, and the Zoom plugin example in Anthropic's knowledge-work-plugins repository uses 15. `IsTimerAutoStopBOEnabled` closes the rooms automatically once the timer ends. The `countdown` field controls the warning given before rooms close; `BOStopCountdown_Seconds_60` gives 60 seconds.

```cpp
option.IsBOTimerEnabled = true;
option.timerDuration = 15;  // 15 minutes
option.IsTimerAutoStopBOEnabled = true;  // Auto-close after timer
option.countdown = BOStopCountdown_Seconds_60;  // 60 second warning
```